**Status indicators vanish inside tmux**

Oleg, a site reliability engineer, likes that his terminal marks each Claude Code session as working, waiting, or done. The marks disappear whenever he launches Claude Code from a tmux pane. He already added `set -g allow-passthrough on` for desktop notifications and assumed it would cover this too.

It doesn't. The indicator comes from the OSC 7501 Program Status Protocol, which a supporting terminal uses to show session state. Inside tmux, Claude Code checks tmux for support instead of the outer terminal, and `allow-passthrough` has no effect on that check.

The fix is to start the Claude Code session outside tmux, directly in the terminal that implements the protocol. If the status is still missing there, Oleg confirms with `claude --version` that he has v2.1.295 or later and that `CLAUDE_CODE_DISABLE_TERMINAL_TITLE` is not set to `1`.